Before announcing a plugin catalog to forty engineers, Devraj wants proof that installation works. His first idea is to push it to the git host and ask a colleague to be the test subject, fixing mistakes one commit at a time.

He can skip that, because a Claude Code plugin marketplace can be built and tested entirely on his own machine. A marketplace is a directory with a `.claude-plugin/marketplace.json` file listing plugins. Devraj creates the directory, copies a plugin in, and writes the file. He then validates, registers, installs and confirms from his shell:

```bash
claude plugin validate ./my-marketplace
claude plugin marketplace add ./my-marketplace
claude plugin install my-first-plugin@my-marketplace
claude plugin list
```

The local run is a fair rehearsal, since his users go through the same loop once the marketplace is hosted somewhere they can reach.